February 19, 2026 marked the retirement of two models on the Claude API and the deprecation of a third. Claude Haiku 3.5 and Claude Sonnet 3.7 were retired that day. The newly deprecated model stayed functional until its own retirement on April 20, 2026, and Anthropic recommends `claude-haiku-4-5-20251001` as its replacement. That third model was Claude Haiku 3, requested as `claude-3-haiku-20240307`. Its ID resembles that of Claude Haiku 3.5, so the two sets of dates are easy to confuse.